**`recalc.py` before a `data_only=True` load**

`recalc.py` is the recalculation script in Anthropic's xlsx skill, and the skill says to run it before reading values from a file that openpyxl has just written. Until then, loading the file with `data_only=True` returns `None` everywhere.

```bash
python scripts/recalc.py output.xlsx
```

One caveat applies when interpreting the results: a formula whose result is the empty string `""` also reads back as `None`.